**Classifier review of actions before they run**

Two things can stop an action in a Claude Code session, including one in a self-hosted environment (a public beta for Team and Enterprise plans). A deny rule blocks the calls it matches no matter which permission mode is active. Separately, one mode has a classifier model examine actions ahead of execution and block those it rejects. That classifier-reviewed permission mode is called auto mode, and switching to it never unblocks a call that a deny rule forbids.